A developer at a shoe retailer keeps each shopper's preferences in a plain text file so the assistant can remember them between visits. The files are growing, and other services now want to read them.

Anthropic's commerce agents guide (September 2, 2026) describes long-term memory, the facts that should survive across sessions, as a system the team builds. It has three parts: how facts are stored, how they are written and how they are read. Memory belongs in the company's systems, not in the model.

A flat markdown profile works when profiles are small and the agent is the only reader, and most production commerce agents outgrow it. The practical replacement is the database the retailer already operates. It stays queryable as the store grows, lets the team build deterministic behavior on specific attributes, and joins to existing user data.